**Q: My manager suggested a round number for our coding agent's Claude task budget. I'd prefer something grounded in data. What's the method, and what does tightening cost me?**

A task budget is the advisory token allowance that Claude sees and paces itself against (beta, not on every current model). Run your tasks with no budget first and record the token spend of each. The 99th percentile of those values is the starting budget. From there, test higher and lower values on your eval, one change at a time.

In Anthropic's coding measurements, pass rate fell a few points as the budget tightened, while cost per task fell by a much larger share. The loss in pass rate grows as the budget gets tighter. Those results are directional, so confirm them on your own tasks.